# Worked example: splitting a Claude Tag Google Cloud setup between two people

Dana is an admin with full Claude Tag management permission. Ravi manages the company's Google Cloud projects. They want Claude Tag to call Cloud Storage through workload identity federation, in which Claude exchanges a short-lived token at a workload identity pool.

Dana handles the Claude side, since connecting an identity takes an organization Owner or an admin with her permission. She works in the **Cloud roles** section of the **Federated agent access** page, listed under **Claude Tag** in the admin settings sidebar. Ravi does the Google Cloud setup from the values that Dana copies out of Claude's admin settings and the provider settings that she passes along.

They settle four points before either of them starts:

1. **Identity form.** Claude can act as the federated identity itself, with IAM roles granted directly, or as a service account that they create. They choose direct grants. In either form, they avoid any permission that would let Claude run its own code as a service account.
2. **Pool type and location.** Ravi asks about reusing a workforce identity pool, but those aren't supported, so he creates a workload identity pool and provider. Any project can hold them, and it doesn't have to own the resources. He also confirms that he can grant IAM roles on the resources Claude will use.
3. **Organization policy.** Their policy restricts which issuers workload identity pools may trust, so Ravi allows `https://identity.anthropic.com/agents` first.
4. **API hosts.** Dana notes the Google API host that Claude will call, `storage.googleapis.com`.

After Ravi finishes the pool, provider and grants, Dana returns to **Cloud roles** to connect the identity.